No model placeholder goes into the address when a self-hosted Claude Managed Agents server calls the Messages route of a gateway that you run. You write that route's full URL without `{model}`, unlike the routes for `bedrock-invoke` and `vertex-raw-predict`, which include it. The gateway's own names for `claude-opus-5-6` and `claude-sonnet-5` go in a map beside the URL. This is the `anthropic-messages` format of the `gateway` provider:

```yaml
inference:
  provider: gateway
  gateway:
    url: "https://llm-gateway.example.com/v1/messages"
    format: anthropic-messages
    model_map:
      claude-opus-5-6: "corp-claude-opus"
      claude-sonnet-5: "corp-claude-sonnet"
```